The initialise mode of the `/ip-legal:portfolio` skill, in Anthropic's claude-for-legal repository, defers to an IP management system when one is connected, such as Anaqua or CPA Global. The skill tells Claude to pull the portfolio through that system's integration. The IP system counts as authoritative, so the `portfolio.yaml` register mirrors it and adds no deadlines that the system does not already have.